A 50-word limit might suit one status update and be wrong for the rest of the conversation. With the Anthropic Python SDK and the Claude Messages API, the limit can be sent as a system instruction that Claude Opus 5.6 receives only until another user message follows it:

```python
client = anthropic.Anthropic()

messages = [
    {
        "role": "user",
        "content": "Draft a short status update on the database migration for the team channel.",
    },
    {
        "role": "system",
        "clear_at": "next_user_message",
        "content": "The reader is on call: keep this reply under 50 words.",
    },
]

response = client.beta.messages.create(
    model="claude-opus-5-6",
    max_tokens=4096,
    messages=messages,
    betas=["mid-conversation-system-clear-at-2026-08-21"],
)

for block in response.content:
    if block.type == "text":
        print(block.text)
```

The final loop prints only the text blocks. The second entry in `messages` is a turn-scoped system message, a beta feature enabled through `betas`.